**Trust policy or permissions policy: locating a Claude Tag AWS denial**

The point at which AWS says no tells you which policy to inspect for a Claude Tag role connection. If Claude signed in and a later action was denied, check the role's permissions policy first, followed by any bucket policy, permissions boundary, or service control policy. If the token was turned away during sign-in, the trust policy is responsible, so examine its `sub` condition and whether the condition keys start with `identity.anthropic.com/agents:`. CloudTrail shows that rejection as `AccessDenied` on the sign-in.